`modernize-verify` is the code-modernization plugin's independent re-check of a module that `modernize-transform` has rewritten. It is invoked as:

```
/code-modernization:modernize-verify $system $module
```

The command re-runs the tests and the comparison of legacy and new outputs, tries new inputs, and gives one verdict. Its role differs from that of `TRANSFORMATION_NOTES.md`, which the plugin treats as Claude's own evidence about the transformation it just carried out.